**`inferenceCredentialKind: "external-idp"` in Claude Desktop**

`external-idp` is a value of the Claude Desktop managed configuration key `inferenceCredentialKind`. It arrived in v2.7032.0 (2026-09-22) for the gateway and Bedrock inference providers. With this credential kind, users sign in through the organization's OpenID Connect (OIDC) identity provider, which is configured with `inferenceIdpOidc` and `inferenceIdpAuthFlow`. Claude Desktop then sends the resulting token as the Bearer credential. Bedrock deployments have an extra requirement: `inferenceBedrockBaseUrl` must be set, because the token is sent to a token-validating proxy at that address.